# Code review: detecting a tool call in a Claude Messages API response

The Python function under review receives the assistant `content` array as parsed JSON. The request went to Claude Opus 5.6, defined a custom `get_weather` tool in `tools`, left `tool_choice` at `auto`, and asked in the `user` message for `get_weather` to be used.

```python
def weather_input(content):
    if content[0]["text"].startswith("I'll help you check"):
        return content[1]["input"]
```

**Comment 1: the string match is fragile.** The author tested against a response whose `content` held a `text` block reading "I'll help you check the current weather and time in San Francisco." and then a `tool_use` block for `get_weather`. Claude Opus 5.6 often describes what it is about to do before a call, so that order is common. The wording and approach change between responses, though. Handle the commentary as ordinary assistant text, and attach no logic to its format.

**Comment 2: the call may be absent.** Naming a tool in a `user` message is a request with no guarantee behind it. Claude Opus 5.6 might answer directly, so the code has to test whether a `tool_use` block is present.

**Suggested revision.** Select by block type and tool name.

```python
def weather_calls(content):
    return [
        block
        for block in content
        if block["type"] == "tool_use" and block["name"] == "get_weather"
    ]
```

An empty list means that no call was made, and the caller needs a branch for that case.

**Comment 3: finish the exchange.** In the Messages API, a custom tool is defined in the request's `tools`, and calls to it come back as `tool_use` blocks. After the application runs the tool, it sends the outcome as a `tool_result` block in the next request. The submitted change extracts the input and never sends that follow-up.